**`/schedule` doesn't work in Claude Code on Bedrock. Alternative?**

Use `/loop` for scheduling:

```
/loop
```

The `/schedule` command is for cloud scheduled tasks, which require a Claude subscription. You have to sign in with a claude.ai account, and the feature can't be reached from a third-party provider or with an Anthropic Console API key.

The advice is identical on each cloud provider that Claude Code supports. Whether you're on Amazon Bedrock, Claude Platform on AWS, Google Cloud (Anthropic managed), Google Cloud (Google managed), or Microsoft Foundry, `/loop` takes the place of `/schedule`.